A table with fixed columns for requests, input tokens and output tokens per minute fits only some rows of Anthropic's sample Claude organization rate limits. Those columns correspond to `requests_per_minute`, `input_tokens_per_minute` and `output_tokens_per_minute`, the limiters on entries of type `model_group`. One entry in the sample Rate Limits API response has none of the three. Its `models` field is `null`, its only limiter is `enqueued_batch_requests`, and its group type is `batch`.